Checking a competitor's traffic, finding top keywords, looking at the demographics of an audience, and comparing performance across industries are four research tasks that one Claude marketplace listing says can be handled with simple prompts. The plugin behind that claim is Similarweb. By the listing's account, it draws on Similarweb's market intelligence data and can be used to research any website or app.